After a trial of an all-purpose AI tool disappointed his contracts team, a head of legal wants to understand whether the problems were unusual. Anthropic's customer story about Legora, a legal technology company that builds on Claude, describes a similar pattern. It says law firms racing to adopt AI often discover that general-purpose models struggle with specialized legal terminology, miss critical nuances in contracts, and fail to adapt when regulations change. The story then sets out what effective legal AI requires: models that match the exacting standards of legal professionals by understanding context across hundreds of pages, catching details that determine case outcomes, and maintaining absolute accuracy. Those three requirements give him criteria for the next tool he tests, bearing in mind that they are Anthropic's framing of the problem.